**`~/.claude/skills/` versus `.claude/skills/` for same-named Claude Code plugins**

`~/.claude/skills/` takes precedence over a project's `.claude/skills/` when both hold a skills-directory plugin with the same manifest name. In a Claude Code terminal session, the copy under `~/.claude/skills/` loads and the project's copy isn't loaded. Claude Code reports the conflict with a row that says which path shadowed the project's copy.